**We trace requests with OTel and mock them with respx. If Anthropic's Python SDK 1.0 breaks that setup, we'll at least get an exception, won't we?**

You won't, and that makes this change easy to miss. Python SDK 1.0 moved its HTTP layer from httpx to httpx2, an API-compatible fork. Tracing or mocking tools based on httpx, such as OTel, Sentry or respx, stop seeing the SDK's traffic after that move, and no error is raised to tell you. Anthropic's instruction for anyone relying on such tools is to make one call at startup:

```python
httpx2.alias_httpx()
```

Leave that call out and those tools silently lose sight of SDK requests.